**Q: My understanding is that the Enterprise Search plugin in anthropics/knowledge-work-plugins only works with the servers already set up in its `.mcp.json`. Correct?**

No. The `.mcp.json` file pre-configures specific MCP servers (the connectors that link the plugin to your tools), but the plugin's CONNECTORS.md states that "any MCP server in that category works." The same file describes plugins as tool-agnostic: their workflows are written in terms of categories such as chat, email and cloud storage rather than specific products. Chat shows how this plays out. Slack is the included chat server for Enterprise Search, yet a different chat tool with an MCP server, such as Microsoft Teams, can fill that category instead.